Midway through a trial, a newly recognized risk comes to light, and the study's medical monitor has to bring options to the leadership meeting the next morning.

The clinical protocol template in the clinical-trial-protocol skill, in Anthropic's anthropics/healthcare repository, gives five examples in section 8.4.1 of corrective actions or changes that might need to be considered in response to an unanticipated problem. The team could modify inclusion or exclusion criteria to mitigate the newly identified risks. It could implement additional safety monitoring procedures. It could suspend enrollment of new participants or halt study procedures for enrolled participants. It could modify informed consent documents to describe the newly recognized risks. It could also provide additional information about those risks to previously enrolled participants. The template offers these as examples to consider, with the aim of protecting the safety, welfare or rights of participants or others.